Amara, a finance analyst, notices that a spreadsheet she built with Claude months ago is still there. This puzzles her, because her company's Claude for Enterprise organization has an arrangement in which Anthropic does not store Claude Code prompts and replies, and she expected her work to vanish as well.

The arrangement, Zero Data Retention (ZDR), covers Claude Code inference and does not reach her spreadsheet. Artifacts in chat conversations and Cowork sessions are not covered by ZDR, and that includes Claude Docs and Claude Sheets. They are kept until deleted, unless the organization sets a retention period for them.

Amara can delete the artifact, or her organization can set a retention period for artifacts. Her developer colleagues face a different rule: with ZDR enabled, artifacts are not available in Claude Code at all.